A podcast hosting service screens listener comments in groups through the Claude API. Its prompt asks `claude-haiku-4-5-20251001` for only a JSON object listing the violations. The developer has the `response` from `client.messages.create` and tries handing the whole object to a JSON parser, when the JSON is actually text inside one of the response's content blocks.

With the Python SDK, the batch moderation pattern parses the reply in two steps:

```python
import json

text_block = next(block for block in response.content if block.type == "text")
assessment = json.loads(text_block.text)
```

The first step goes through `response.content` and takes the first block whose `type` is `"text"`. The second loads that block's `text` as JSON. The resulting `assessment` holds the `violations` list, where each entry has an `id`, `categories` and an `explanation`. To keep the text loadable, the prompt tells Claude not to include markdown formatting or code fences.